Anthropic's approval for a customer to use an Enterprise Frontier Safeguards feature, such as `cmek` (customer-managed encryption keys), is distinct from that feature being set up or switched on, which happens in a separate step. A Claude API user profile reports the approval: `active` if Anthropic has approved the represented entity for the feature, `inactive` otherwise. That value is the feature's `status` under `programs.efs.features`, read from a retrieved profile when the request sends no user-profiles beta header.